**Creating an OpenTelemetry destination from the CLI fails on the Claude API even though I'm signed in. Listing my env shows `ANTHROPIC_API_KEY`. Related?**

Quite possibly. When `ANTHROPIC_API_KEY` is set, the SDK and the CLI send that key in place of your sign-in or token. On the Claude API, that's the thing to check when a request to add, change, or delete a destination (the OTLP endpoint that receives your spans) fails. Leave the variable unset for those calls:

```bash
unset ANTHROPIC_API_KEY
```

Then run the request again so that your sign-in or token is used. Adding and changing destinations also requires the admin role in the Claude Console organization; the developer role can view them.